A developer building a market-research assistant wants to know whether Anthropic's research measurements resemble her workload: long investigations that end in a written report. The relevant benchmark in the Claude Platform guidance on optimizing cost and intelligence is DeepResearch Bench II (Li et al., 2026). It contains 132 research tasks across 22 domains, each graded against binary rubrics derived from expert reports.

Anthropic measured a 50-task subset drawn from all the benchmark's themes, half in English and half in Chinese. Every setting ran on the Messages API with adaptive thinking, one attempt per task and 3 runs per setting. The settings were Claude Sonnet 5.5 at `high` effort, Claude Opus 5.5 at `medium`, and Claude Fable 5.1 and Claude Fable 5.2 at `low`, `medium`, and `high`. Fable 5.2 ran before its release on 46 of the 50 tasks. She can compare that setup with her assistant's design.